Someone who cannot open a repo directly can still have Claude read it from a shared channel, provided the channel's profile gives Claude that permission. Per-user Access Control Lists start from "what can this user do?", whereas here the deciding question is "what can this agent do in this compartment?" Anthropic admits the arrangement is unusual and argues that autonomous, multiplayer agents make it a necessary step. The model behind it is agent identity in Claude Tag.